Finance at a logistics company has opened a new cost center, CC-4410. The developer's script needs to label claude.ai projects with it, but the `cost_code` category accepts only approved codes and this one isn't among them.

In Claude Enterprise project tags, that category is a tag key. When its `allow_any_value` field is `false`, projects can take only the values on its list, so the missing value has to be added. The Admin API request (beta, header `ce-project-tags-2026-10-09`, which the SDK sends) takes the tag key's ID, not its name. In the Python SDK:

```python
client = anthropic.Anthropic()

tag_value = client.beta.organization.apps.project_tag_keys.values.create(
    "tkey_011CApj74oBi3YEPAowfXi4W",
    value="CC-4410",
)

print(tag_value.value)
```

The response is a `project_tag_value` object with `project_tag_key_id`, `value`, `created_at` and `archived_at`. The client reads the Enterprise Admin API key from `ANTHROPIC_API_KEY`.